Querying TRES Finance for DeFi positions requires knowing which protocols a wallet uses, since `getStatelessWalletsPositions` returns empty results without an `application` filter. DeBank's `all_complex_protocol_list`, fetched per wallet, reveals the protocols that have positions. Each DeBank protocol name is then translated into a TRES application name in lowercase, hyphenated form, such as "uniswap-v4". This discover-then-map order is prescribed by `tres-asset-balance-validation`, a skill in the TRES Finance plugin for Claude Code.